**Writing a runbook for a new Claude Tag rollout. Which steps still need a person in claude.ai even though we use Terraform?**

Plan for two manual steps: creating a Bundle and connecting a Slack workspace. The Anthropic Terraform provider has no resource for either one, and both can be done in claude.ai.

Terraform picks up from there. Once a Bundle exists, the `anthropic_beta_claude_tag_bundle_target` resource manages a Bundle target, which is the attachment of that Bundle to a channel or a workspace. Channel setup and workspace settings have their own resources, `anthropic_beta_claude_tag_slack_channel` and `anthropic_beta_claude_tag_slack_workspace`. All of this runs on the Claude Tag API, a beta that only Claude Enterprise organizations can use.